A partner forwards Aisha, a first-year analyst at an investment firm, a single company name with the note "what do we know about these people?" She has no need for a list yet. She has to be sure she has the right business and understand it properly.

In the Grasp plugin for Claude, a marketplace plugin of deal-work workflows, this job belongs to the `company-lookup` skill. It is meant for the case where the current task is to resolve, validate or analyze one specific company in Grasp. The listing's examples are understanding a named target, a buyer, a reference company or a sample company. The condition that matters is the count: one company. Aisha's request fits because the partner named a single firm. Building a long list of similar firms is described under a different skill in the plugin, `creating-tables`.